**Connectors API access with a Compliance Access Key**

The Connectors API is part of the Admin API and is in beta for Claude Enterprise organizations. Since December 9, 2026, a Compliance Access Key with the `read:compliance_org_data` scope can use it to read the organization's connectors and connector requests. The approvals, denials, and blocks that Enterprise Admin API keys make are recorded in the Activity Feed of the Compliance API.